**I want real quotes in my engagement brief but no names next to them. Surely I don't need to spell that out for Claude?**

You should spell it out. When Claude analyzes employee survey responses in Claude Cowork, state the privacy rule explicitly in the prompt and don't leave it implied. The recommended engagement survey prompt ends with this sentence:

```
Never attribute a quote to an individual.
```

That line tells Claude to leave names off the quotes. It matters here because the same prompt asks for two or three supporting quotes per theme, so employees' own words will appear in the People brief. If you rewrite the prompt in your own style, keep that instruction in.